**Q: About to create my first Compliance Access Key. Can I start with one permission and widen it as the project grows?**

Not on the same key. A Compliance Access Key (`sk-ant-api01-...`) keeps exactly the scopes chosen at creation, and gaining another scope means creating another key and switching your integration over to it.

Before you create it, list the Compliance API endpoints you plan to call and select a scope for each kind. The Activity Feed calls for `read:compliance_activities`. Organizations, roles, groups, effective settings and Security posture call for `read:compliance_org_data`. If you leave one out, those endpoints return a 403 `permission_error` whose message shows the scopes the key has and the scopes the endpoint accepts.